A fitness-coaching service has thousands of members, and each needs separate training notes that Claude keeps between chats. Its engineer notices that Claude always asks for paths starting with `/memories` and worries that everyone would share one folder on the server.

In Claude Platform's memory tool, `/memories` is only a prefix. The application's handler, meaning the code that runs the file operations Claude requests, maps that prefix onto real storage. A per-user directory is one option, and keys in a database are another.

For the coaching service, a request for `/memories/progress.txt` in one member's chat can resolve to that member's directory, while the same path in another chat resolves to a different one. The mapping is the handler's job because the tool is client-side. The handler must also reject paths outside `/memories`. The memory tool runs on all Claude 4 and later models.